`SDKPermissionDenial` is the type that the TypeScript Agent SDK (`@anthropic-ai/claude-agent-sdk`) uses to describe one denied tool use. It holds the tool's name in `tool_name`, an ID string in `tool_use_id`, and the call's input as an object in `tool_input`. A fourth field, `auto_mode_unchecked`, is optional and requires Agent SDK v0.3.337 or later. Denials are listed in the `permission_denials` array of the result message.

```typescript
type SDKPermissionDenial = {
  tool_name: string;
  tool_use_id: string;
  tool_input: Record<string, unknown>;
  auto_mode_unchecked?: "no_check_in_session" | "no_verdict";
};
```